A consultant setting up a news briefing agent for a small nonprofit wants to know what she can adjust about the way it searches the web before she writes any configuration.

In the Anthropic Terraform provider, the `anthropic_beta_agent` resource defines a Claude Managed Agents agent, and its search settings live in `tools.agent_toolset_20260401.configs.web_search`. The block has five attributes, all optional. `allowed_domains` restricts results to listed domains and their subdomains, while `blocked_domains` keeps listed domains and their subdomains out; the two cannot be combined. `enabled` sets whether the tool is available to Claude and overrides `default_config`. `permission_policy` controls whether calls are auto-approved or require confirmation. `user_location` gives an approximate location for localizing results.

```terraform
# under tools.agent_toolset_20260401.configs
web_search = {
  enabled         = true
  blocked_domains = ["ads.example.com"]
}
```

The provider is in public beta, so breaking changes may require updates to her configuration.